**`skill-creator`**

`skill-creator` is a Skill that automates much of the workflow for evaluating an Agent Skill. It handles running evals (test cases for the skill), grading assertions (verifiable statements about the output), aggregating benchmarks, and presenting results for human review. It is published at https://github.com/anthropics/skills/tree/main/skills/skill-creator. Because it presents results for a person to look over, the human review step remains part of the process.